Supersql is a plugin listed in the Claude marketplace at claude.com/marketplace/plugins/supersql. Its listing describes it as a SQL client and database client for Postgres and SQLite files on a Mac. Alongside a set of skills, the plugin includes a connector, also named Supersql, which connects to mcp.supersql.app.